Editing footage through natural-language instructions and turning a brief into finished assets are the two uses that Anthropic names for one creative listing on Claude Marketplace. The product serves creative and marketing teams and handles three media, both generating and editing them: video, images and audio. Added in the November 4, 2026 announcement, the partner is Runway.